`phone_recording:write` and `phone_recording:write:admin` are Zoom classic OAuth scopes for viewing and managing call recording information, the first for the user's own recordings and the second for all users' recordings. According to the classic OAuth scopes reference in the Zoom plugin for Claude (anthropics/knowledge-work-plugins), each scope is associated with the same three APIs: Delete a call recording, Update Auto Delete Field and Update Recording Status.